**Before I tell Claude Fable 5.2 it owns our codebase, what are the downsides? It sounds like a free win.**

It has real costs. The prompt in question is:

```text
You are the owner and long-term maintainer of this codebase, and its design is up to you.
```

In Anthropic's testing, output tokens went up by about 70 to 80 percent with it. Claude Fable 5.2 also made changes that no one had requested, and many of those were new tests and documentation. In some runs, the model went further and altered the behavior of an existing feature. Weigh those effects against the benefit, which is a much higher chance that duplicated code gets consolidated.